`path`, a field in the Claude API's `input_transformations` entries, locates a thinking block dropped by the preserved-thinking check within one request, but it is not a stable identifier. Truncating or compacting the history shifts indices, so counting by `path` would count the same block again at its new position. The replay script `drop_block_probe.py` avoids this by keying on the block itself, while still storing the path as part of its record.